**Complete curl: update a deployment's schedule on Google Cloud (Anthropic managed)**

*I'm comfortable with gcloud but haven't touched Managed Agents much. What does a full request to reschedule a deployment look like on Google Cloud?*

A deployment is a configured agent instance with an optional schedule, and the beta Update Deployment endpoint changes it. On Google Cloud (Anthropic managed):

```bash
curl https://claude.googleapis.com/v1/projects/$ANTHROPIC_GOOGLE_CLOUD_PROJECT/locations/global/workspaces/$ANTHROPIC_GOOGLE_CLOUD_WORKSPACE_ID/invoke/v1/deployments/$DEPLOYMENT_ID \
    -H 'Content-Type: application/json' \
    -H 'anthropic-version: 2026-10-21' \
    -H 'anthropic-beta: managed-agents-2026-04-01' \
    -H "Authorization: Bearer $(gcloud auth application-default print-access-token)" \
    -d '{
          "schedule": {
            "expression": "0 9 * * 1-5",
            "timezone": "America/Los_Angeles",
            "type": "cron"
          }
        }'
```

Fill in three variables: the project, the workspace ID and the deployment ID, all of which live in the URL. `gcloud` supplies the access token from application default credentials. The cron schedule shown, weekdays at 9:00 in `America/Los_Angeles`, fully replaces whatever schedule the deployment had.